**Four organizations, one question: is the Spend Limits API the right fit?**

The Spend Limits API does three things for a Claude Enterprise organization. It sets a spend limit on each member, shows where a member's limit is inherited from, and lets admins review or act on requests for a higher limit. Its eight endpoints belong to two resources, spend limits and spend limit increase requests. The following cases show who can adopt it and what they need first.

**A startup that builds on Claude Platform through Claude Console.** The API is not an option, because Claude Platform (Claude Console) organizations do not have access to it.

**A consultancy on a usage-based Enterprise plan.** The API fits, and no usage credits need to be set up.

**A publisher on a seat-based Enterprise plan.** The API fits after one preparation step: turning on usage credits in claude.ai Organization settings, at https://claude.ai/admin-settings/usage. The toggle is labeled **Turn on usage credits** or **Enable extra usage**. An admin who cannot switch it on should ask the primary owner, an organization owner or the Anthropic account team.

**An Enterprise customer whose finance team wants charts of cost over time.** This is a reporting need, so a different API answers it. Per-user and time-bucketed usage and cost reporting comes from the Analytics APIs or the Usage and Cost Analytics API. The Spend Limits API gives each member's period-to-date spend alongside their limit, and it becomes relevant once the team wants to manage those limits.

An Enterprise organization unsure whether its plan is usage-based or seat-based can check https://support.claude.com/en/articles/11526368.